# Troubleshooting: listing Claude API service accounts fails with an Admin API key

**Symptom.** You call `GET /v1/organizations/service_accounts` in the Claude API with an Admin API key, and the credential is not accepted.

**Cause.** The List Service Accounts endpoint does not take Admin API keys. It requires an OAuth access token that has the `org:admin` scope.

**Why this is easy to miss.** The reference curl command names its variable `$ANTHROPIC_API_KEY`:

```bash
curl https://api.anthropic.com/v1/organizations/service_accounts \
    -H 'anthropic-version: 2026-10-21' \
    -H "Authorization: Bearer $ANTHROPIC_API_KEY"
```

Despite that name, the value sent after `Bearer` has to be the `org:admin` OAuth access token. The variable name is only a placeholder, and putting an Admin API key into it does not satisfy the endpoint.

**Fix.** Obtain the right token in one of two ways:

1. Log in with the `ant` command and request the scope explicitly:

   ```bash
   ant auth login --scope org:admin
   ```

2. Use a workload identity federation (WIF) rule that provides an access token with the `org:admin` scope.

Then repeat the request with that token in the `Authorization` header.

**What to rule out.** The `anthropic-version` header is optional on this endpoint. The command above sends `anthropic-version: 2026-10-21`, but adding or removing that line does not change the credential requirement. When you check a failing call, confirm two things about the bearer value: that it is an OAuth access token rather than an Admin API key, and that it carries the `org:admin` scope.